**Q: Before I try the Claude Agent SDK quickstart, I'm curious: what does that bug-fixing agent do, and how will I know it worked?**

You give it this `utils.py`:

```python
def calculate_average(numbers):
    total = 0
    for num in numbers:
        total += num
    return total / len(numbers)


def get_user_name(user):
    return user["name"].upper()
```

Working on its own, the agent reads the file and spots the inputs that would crash it: `calculate_average([])` divides by zero, and `get_user_name(None)` raises a TypeError. It then edits the file to add error handling. Along the way the script prints Claude's reasoning and each tool call, and its last line is `Done: success`, where `success` is the `subtype` of the result message. Open `utils.py` afterward and you'll find defensive code for empty lists and null users.